`BetaToolRunner` is the object returned by `client.beta().messages().toolRunner(...)` in the Claude Java SDK (beta), and iterating it yields `BetaMessage` objects. Tools reach it through `.addTool(...)` on the `MessageCreateParams` builder.

```java
BetaToolRunner runner = client.beta()
    .messages()
    .toolRunner(MessageCreateParams.builder()
        .model(Model.CLAUDE_OPUS_5_6)
        .maxTokens(1024)
        .addUserMessage("Search for information about the climate of San Francisco")
        .addTool(searchDocuments)
        .build());

for (BetaMessage message : runner) {
    IO.println(message);
}
```

The `searchDocuments` value is made with `BetaRunnableTool.of(SearchDocuments.class, input -> ...)`, which pairs an input class with a lambda. That class is described by `@JsonClassDescription`, and its fields by `@JsonPropertyDescription`.